# Outcome Checks and Path Checks Compared

Anthropic's single-agent-loop-kit helps teams test whether a router with specialist subagents can be replaced by one agent loop. Its Baseline step separates two ways of grading a task.

| | Outcome check | Path check |
| --- | --- | --- |
| What it looks at | What changed in the systems and what the user was told | Which agent or tool ran |
| Role in the shared eval | This is what the set should grade | Not graded, because such checks break the moment the design changes |

Routing accuracy, which asks whether the right subagent got picked, shows the problem. The kit says to leave such an eval as it is while there is a router, and not to use it for comparing designs, since a single loop has no route to grade.

Per-subagent evals are handled differently. They are kept, and once a subagent is folded into the main agent as a skill, they are pointed at the main agent and become that skill's own eval. Where a team has one shared set with tags or groups, each group counts as a subagent's slice and is read separately after the fold. A dataset lacking a runner is noted, and gets a runner only if it would join the main metric.

Leaving the path ungraded does not mean bypassing or ignoring it. The runner has to call the app's real entry point, so routing, retries and context assembly are all exercised. For every task it records the pass or score, wall-clock latency, input and output tokens, the number of model calls, and which agents ran. That last item is stored as `by_agent`, and the kit's chain check, a later check on chains of subagents, needs it.